# Worked example: stopping Claude from messaging in Teams

Priya, a Microsoft Entra administrator, works at a company on a Claude Team plan that uses Claude's Microsoft 365 connector. The company wants Claude to stop starting chats and sending messages in Teams. Claude needs three Microsoft permissions for those actions:

```
ChatMessage.Send
ChannelMessage.Send
Chat.Create
```

**Revoking for the tenant.** In the Microsoft Entra admin center, Priya opens **Enterprise applications**, selects **M365 MCP Server for Claude**, and opens **Permissions**. On the **Admin consent** tab she locates `ChatMessage.Send` under **Microsoft Graph**, opens the menu beside it, selects **Revoke permission**, and confirms. She does the same for the other two.

**Checking individual grants.** Those steps revoke the permissions for the tenant, meaning the organization in Microsoft Entra. Anyone listed on the **User consent** tab still holds their own grant, so Priya removes those with Microsoft Graph or PowerShell.

**Watching for overlap.** Priya keeps in mind that a revoke doesn't always stop a tool, since a different permission can cover the same one. Outlook search shows how: it can continue through `Mail.ReadWrite` after `Mail.Read` is gone.

**Blocking in Claude.** A tool that needs a revoked permission can fail with an error such as "Failed to call tool". Because her company is on a Team plan (the same applies on Enterprise), Priya asks a Claude Owner to set the affected tools to **Blocked** under **Organization settings > Connectors**. Claude can't use a blocked tool through this connector for any member, so it no longer tries.